`--resume` and `--continue` bring a user back to an earlier Claude Code conversation, and by default they bring back its system prompt too. Claude Code records the prompt on the conversation's first request, and each later request reuses that recorded copy until the conversation is compacted. Leaving and returning does not trigger a rebuild. The reuse applies wherever recording is on; `--system-prompt-snapshot off` disables it, and outside of cloud sessions bare mode (`--bare`) has it off unless `--system-prompt-snapshot on` is given.

```bash
claude --resume auth-refactor
```